**Answering a task that asks for more information**

A task on a modern-era MCP connection (revision 2026-07-28) can stop partway because it needs something from the user. In the MCP Inspector's web client, the question arrives as an embedded elicitation inside the pending-request modal, the dialog used any time a request waits on you. Your reply travels as `inputResponses` in a `tasks/update` request, after which the following poll completes. While the task waits, its state is `input_required`.